**`compaction_signature_invalid`, `compaction_content_mismatch` and `compaction_tool_changes_mismatch`**

These three codes are HTTP 400 errors with which the Claude Messages API checks a `compaction` block against what it returned. `compaction_signature_invalid` means that the block's `signature` does not verify. `compaction_content_mismatch` means that the block's `content` differs from the text its `signature` recorded. `compaction_tool_changes_mismatch` means that the block's `tool_changes` differs from what was returned with the block.

```
error_code: "compaction_signature_invalid"
error_code: "compaction_content_mismatch"
error_code: "compaction_tool_changes_mismatch"
```